`auth_token` is the `anthropic.AsyncAnthropic` argument through which the sample Python webhook handler for self-hosted Claude Managed Agents workers (beta) supplies its credential. The value passed is the environment key, read from `ANTHROPIC_ENVIRONMENT_KEY` on the handler host, so the client authenticates with that key.

```python
import os
import anthropic

environment_key = os.environ["ANTHROPIC_ENVIRONMENT_KEY"]
client = anthropic.AsyncAnthropic(
    auth_token=environment_key,
)
```